A laundromat chain already watches its payment terminals and machine sensors in one monitoring system. The new agent that schedules repairs is invisible there, and the developer is about to write a forwarder that copies the agent's activity across by hand.

For Claude Managed Agents, which is in beta, set up OpenTelemetry tracing instead. With tracing configured, a session's turns, model requests, and tool uses appear in your observability platform, which is the system the operations staff already watch.

A one-off question, such as why the agent booked a technician for the wrong branch, has a shorter route. The session viewer in the Claude Console lets you inspect what an agent did in a session without writing any code. Open it from `platform.claude.com/sessions`. Only Developers and Admins can access the viewer, so staff in other roles need one of them to look.